No exemptions, says the network lead at a bicycle-sharing operator: the proxy decrypts everything leaving the building. A developer connecting the dock-status server through an MCP tunnel in Claude Enterprise needs to know which containers to rebuild.

This is the choice to inspect all connections, and the list of images depends on how the install gets its certificates:

| Install | Add the forward proxy's certificate authority (CA) to |
| --- | --- |
| Uses a setup token | `tunnel-gateway` and `tunnel-client` |
| Your own certificates, no setup token | `tunnel-client` only |

If the setup component created a running install's CA, use the first row even once the token is revoked.

Choose full inspection only when you trust the forward proxy with both the setup token and the connect token. Once `tunnel-client` trusts its CA, the forward proxy can send its own requests to your MCP servers, so require OAuth on each server.